**Which email Claude for Government shows**

When a person's sign-in token carries one email address and the agency's directory holds another, the token's address has no effect if the directory manages that person. What Claude for Government displays follows the directory and stays in step with it. This handling applies to users managed through SCIM provisioning, the automatic sync of users and groups from the identity provider.